**Quick Troubleshooting Checklist for Zoom Windows SDK builds**

The Quick Troubleshooting Checklist in the Zoom plugin's build-errors guide (Anthropic's knowledge-work-plugins repository) has nine questions. Five concern includes: whether `<windows.h>` is first, `<cstdint>` follows it in all headers, `<cstdint>` precedes any SDK header, `meeting_audio_interface.h` comes before `meeting_participants_ctrl_interface.h`, and `zoom_sdk_raw_data_def.h` is included for raw data delegates. The other four ask whether all pure virtual methods are implemented, `WIN32` is defined, signatures match the SDK interface exactly including `const`, and methods under `#if defined(WIN32)` are handled correctly.